**Mid-turn user messages on Claude Sonnet 5.5**

A mid-turn user message is input the user types while Claude Sonnet 5.5 is partway through a multistep task. It should be delivered as a user turn. Take the user message that carries the `tool_result` blocks and append the user's words as a text block after the last `tool_result`. User text must never go inside a `tool_result` block, because that is the placement Claude Sonnet 5.5 most often misreads as prompt injection.